**Q: I keep seeing Shapes mentioned alongside Claude. What is it, and what does it have to do with HR data?**

Shapes is a plugin listed in the Claude Marketplace under the tagline "Analyse your live people data, right in Claude". The piece that does the linking is called Shapes MCP, and the listing describes it as connecting Claude directly to your live HR data, which the tagline calls people data. In practice, the plugin is meant to let you analyse your organization's HR information from inside a Claude conversation. The Shapes listing names 24 tools, covering employees, reporting hierarchy, performance reviews, time away and attendance, and it offers an "Add to Claude" link.